To teach an incident response agent a team's own runbook conventions, Anthropic's site reliability engineering (SRE) example relies on a Skill. The Skill gets uploaded and is then attached to the Claude Managed Agent. Gagan Bhat of Anthropic's Applied AI team covers this step in the webinar "Cooking with Claude: Building an SRE Incident Response Agent."